**`client.beta.sessions.events.tool_runner()` and custom tool spans**

In the Claude Python SDK, `client.beta.sessions.events.tool_runner()` runs tools for a Managed Agents session and emits `anthropic.custom_tool_use <name>` OpenTelemetry spans. Those spans carry `gen_ai.operation.name=execute_tool`, `gen_ai.tool.name`, `gen_ai.tool.call.id` and `anthropic.session.id`. Without the helper, the SDK doesn't run the custom tool, so the span's name and attributes are your choice. Reusing those four attributes makes your span line up with tool-runner spans in dashboards. Tracing is in beta and attribute names can change.